**Someone told me Balyasny first suspected its own test was broken when Claude Fable 5's results came in. Did that happen?**

It did, for one part of the results. Charlie Flanagan, Chief AI Officer of Balyasny Asset Management, said the firm had a set of economics problems that no model it tested had ever completed successfully until Claude Fable 5. Because this was a material step change versus every model tested, the firm initially treated it as a potential evaluation issue. Before accepting the result, Balyasny reran the evaluation, independently checked the task and scoring logic, and reviewed the outcome with Anthropic. Only then did it conclude that the improvement was real. Flanagan, in the interview Anthropic published on September 17, 2026, called it "a wow moment."